# How to Plan Screen Sharing and Participant Video in a Zoom Video SDK Web App

This how-to suits a team adding screen sharing to a custom video app built on the Zoom Video SDK for Web, a JavaScript library for browser video sessions. It draws on the `video-sdk/web` skill from the Zoom plugin in Anthropic's knowledge-work-plugins repository.

1. **See whether the React library applies.** For React apps, the official `@zoom/videosdk-react` library offers `ScreenSharePlayerComponent` and `VideoPlayerComponent` as pre-built components. Its hooks are `useSession`, `useSessionUsers`, `useVideoState` and `useAudioState`. The file `examples/react-hooks.md` covers the library.

2. **Build the sending side.** A participant's share is sent with `startShareScreen()`. Check `isStartShareScreenWithVideoElement()` to learn which element type is the correct one to use.

3. **Build the receiving side.** Viewing a share relies on `startShareView()` together with the `active-share-change` event. Patterns for both directions are in `examples/screen-share.md`, and the event is covered in `examples/event-handling.md`.

4. **Handle people who arrive late.** A user who joins a session already in progress will not automatically see the videos of those who were there first. The app must loop through `getAllUser()` itself and call `attachVideo()`, the SDK's method for displaying video. The file `examples/video-rendering.md` covers this case.

5. **Test both join orders.** Try one run in which the viewer joins first, and another in which the viewer joins after other participants have started their cameras. The second run exercises the manual loop from step 4.